A Messages API request fails with an error when a web fetch URL filter names a tool that has no match of the right kind in the request's `tools` array. A `server_tool_results` filter needs a server tool (`web_search` or `web_fetch`), and a `client_tool_results` filter needs a client tool. Here the filter is valid because `web_search` is declared:

```json
{
  "tools": [
    { "type": "web_search_20250305", "name": "web_search" },
    {
      "type": "web_fetch_20260318",
      "name": "web_fetch",
      "url_sources": {
        "server_tool_results": {
          "type": "only",
          "tools": [{ "type": "tool_reference", "name": "web_search" }]
        }
      }
    }
  ]
}
```

Each entry in such a `url_sources` filter is a `tool_reference` object.